High-frequency customer-facing workloads raise the question of latency, and Anthropic says one Claude model class is often the best choice for them. The same class suits high-volume sub-agents within multi-agent orchestration setups and, by balancing performance, cost and speed, covers the widest range of general-purpose uses. In its model selection article of July 24, 2026, Anthropic identifies this versatile class for everyday tasks as Sonnet.